# What is filled in for you, and what is not, in Workload Identity Federation

Setting up Workload Identity Federation for the Claude API involves issuers (registered identity providers), rules (conditions mapping a JWT to an identity) and service accounts (the non-human identities). Some settings have defaults, while others must be supplied.

## Defaults

- **JWKS source on an issuer: `discovery`.** This setting tells Anthropic how to get the keys that verify JWT signatures. The default suits providers serving `/.well-known/openid-configuration` at the issuer URL. Switch to `explicit_url` to name a JWKS endpoint directly, or to `inline` to upload keys for an issuer the public internet cannot reach, such as a private Kubernetes cluster.
- **`scope` on a rule: `workspace:developer`.** It equals a workspace API key's access. Certain product flows lock the scope; rules from the MCP tunnels create-tunnel modal get `workspace:manage_tunnels`.
- **`token_lifetime_seconds`: 3,600.** Values from 60 to 86,400 are allowed.
- **Workspace membership: the default workspace.** Service accounts are organization-level, and all of them belong to it.

## Left to you

- **A matcher.** Set `subject_prefix`, `claims` or a Common Expression Language `condition`; at least one is required. An exact `audience` may be added but is insufficient by itself. All configured matchers have to pass.
- **Other workspace memberships.** Add the service account to any non-default workspace where it should act, whether through a federated token or an organization-scoped service account key. An exchange fails when the account is not a member of the token's workspace.
- **`workspace_id`, for broad rules.** A rule enabled for one workspace scopes its tokens there. A rule enabled for several workspaces, or all, needs the exchange request to set `workspace_id` to one of them, or the exchange fails.